**What should our Slack admin verify before I call Set Up Slack Channel in the Claude Tag API?**

Four things. The setup request confirms them first and returns `404` if any fails:

- The channel is in the workspace.
- The channel isn't archived.
- Claude's Slack app can see the channel.
- The workspace has the app installed.

The last item changes if your organization owns the workspace through a Slack Enterprise Grid: the app must then be installed on the Grid. These conditions are also the first place to look when a setup request comes back `404` with no error code. The Claude Tag API is in beta and available to Claude Enterprise organizations only.